**Q: Is CLAUDE_SKILL_DIR an env var? I want to read it from inside my skill's Python script.**

No. `${CLAUDE_SKILL_DIR}` is a placeholder in the text of a custom skill, not an environment variable, so don't look for it in your script's environment. You write it in `SKILL.md`, the skill's instruction file, as part of a script's path:

```text
python3 ${CLAUDE_SKILL_DIR}/scripts/render.py
```

When the skill loads, Claude Code and Cowork substitute the skill's folder for the placeholder, so the path resolves wherever the skill is installed. Chat on claude.ai copies the skill's folder into the code execution sandbox, so for that setting also keep the path readable relative to `SKILL.md`, as in `scripts/render.py`.